# Review: A Draft Claude Code Cost Runbook for Console and Cloud Users

A platform team runs Claude Code through the Claude Console (API) for one group and through Amazon Bedrock for another. Their draft runbook reads:

```text
1. Developers with API keys run /usage-credits to manage spend.
2. All Claude Code spend is checked on the Console Cost page.
3. Live per-user dashboards come from the Console dashboard.
```

**Line 1 needs to be removed.** Usage credits are a subscription feature that lets someone continue past a plan's usage limit. The `/usage-credits` command is used after signing in with a claude.ai subscription through `/login`, and it isn't available with API key authentication. It can also be missing where an organization can't turn usage credits on. For the Console group, cap spend with organization and workspace spend limits.

**Line 2 holds only for the Console group.** The Console Cost page is where Console spend appears. For Amazon Bedrock, as for Google Cloud's Agent Platform and Microsoft Foundry, spend shows in the cloud billing console and is capped with that cloud's budget controls.

**Line 3 should be split by route.** Console users get per-user reporting from the Console dashboard or the Claude Code Analytics API. Users on a cloud provider get it from OpenTelemetry or an LLM gateway.

**Recommendation for the live dashboards.** The team wants near-real-time figures for both groups in its own observability stack. Claude Code's OpenTelemetry export fits that need, since it works on every setup and is the only option that streams per-user token and cost metrics there in near real time.